Searching her Terraform state for a workspace ID, a developer at a co-working space booking service finds a colleague's email address instead. Nobody typed it into the configuration, which manages the company's Claude Platform organization through the Anthropic Terraform provider (in beta).

The address came from a lookup that a teammate added the week before. The provider has two data sources for organization members, `anthropic_organization_user` and `anthropic_organization_users`. A data source reads existing information into a configuration. When you use either of these two, Terraform's state, its record of the configuration, holds members' names, emails, and roles in plain text.

These details are in state only if the configuration uses one of the two data sources. Marking the values as sensitive doesn't remove them: it hides them from plan output, but Terraform still stores them in state.